Rosa runs a small catering business and uses Claude Code to maintain her ordering scripts. She connected a Telegram bot so she can ask Claude things from her phone, and now she wonders whether a stranger who finds the bot could message it and get instructions into her laptop session.

The setup she uses is a Claude Code channel, a research preview feature in which an MCP server pushes messages into a running session. The Telegram, Discord, and iMessage channel plugins each check direct messages against a sender allowlist. A direct message from someone else reaches Rosa's session only after she has added that person to the list. The same check explains a related symptom: if her business partner sends the bot a direct message and nothing shows up in Claude Code, a missing allowlist entry is the first thing to check.